Leaving the summary blank, running past 1,024 characters or adding an XML tag each breaks the rules for a custom Agent Skill on Claude Platform. So does a summary that explains the Skill's function but never says when Claude should reach for it. The example below states both the function and the occasion:

```markdown
---
name: pdf-processing
description: Extract text and tables from PDF files, fill forms, merge documents. Use when working with PDF files or when the user mentions PDFs, forms, or document extraction.
---
```

That summary is the `description` field. It and `name` are the two required YAML frontmatter fields of `SKILL.md`, the file no Skill can omit.